**Timeline: from a Graph write to a changed Claude Office add-in**

This sequence traces a per-user extension attribute, a config value stored on an Entra user, as described by the `update-user-attrs` command of the `claude-for-msft-365-install` plugin.

**Before the write.** The value must fit in 256 characters. On Anthropic's Entra app it must also be one of eight registered keys. Other per-user settings, namely `azure_api_key`, `disabled_features`, `available_models`, `inference_headers`, `gateway_api_format` and the `otlp_*` telemetry keys, are returned by an admin-hosted bootstrap endpoint instead. Its address, `bootstrap_url`, sits in the manifest as one value for all users, and the endpoint identifies each user from the Entra token it validates.

**At the write.** The Microsoft Graph PATCH succeeds immediately and prints nothing, because it returns 204 with an empty body.

**Immediately after.** Graph reads have no lag, so a GET to `https://graph.microsoft.com/v1.0/users/<upn>?$select=extension_c2995f3111e74882b7a7ef9def0a0266_<key>` confirms the value at once.

**Up to an hour later.** The add-in gets the value from the user's ID token at NAA sign-in, and Azure's STS caches token claims. During this window the add-in may behave as if unconfigured, which is the cache and not a failed write. The user can wait and retry. Closing the taskpane is not enough to get a new token, but quitting the Office app completely forces a fresh NAA token at the next launch.

**Once the claim arrives.** The attribute takes precedence over a manifest param for the same setting. A bootstrap response, if it supplies that setting, overrides both.